**Who may run a plugin skill in Claude Code**

A plugin author may want one skill to run only when the user types its command, another to be used only by Claude, and a third to be open to either. Claude Code supports all three arrangements for plugin skills, which are `SKILL.md` files of instructions kept under `skills/`. The choice is made skill by skill, and the place to make it is the frontmatter of that skill's `SKILL.md`.